**Q: A colleague told me I can just tell Claude in plain language to change my IP playbook in the ip-legal plugin, without opening any files. Is she right?**

She is. The cold-start-interview skill, which sets up the ip-legal plugin in Anthropic's claude-for-legal repository, ends with a note on changing the practice profile, the document that records your positions as an IP practice. The note says you can always say something like "update my playbook to prefer X" or "change my approval threshold to Y," and the relevant skill will write the change for you.

Here X and Y stand for your own preference or threshold. You state the new position in conversation, and the skill responsible for it records the change.